Kwame is wiring up a box at the top of Canopy where a user types a few words to find tickets or projects. He needs to know which server call backs it and whether the words go in a request body.

The Canopy build plan, a spec for a JIRA-like app at `prompts/canopy/BUILD_PLAN.md` in the archived repository anthropics/riv2025-long-horizon-coding-agent-demo, defines one route for this in `shared/src/endpoints.ts`:

```typescript
search: { method: 'GET', path: '/search', query: SearchQuerySchema, response: SearchResultSchema },
```

It is a GET, and the input goes in the query rather than a body. The Zod schema `SearchQuerySchema` requires `q` and accepts an optional `projectId`, a `type` of `issues`, `projects` or `all` (default `all`), and a `limit` from 1 to 50 (default 20). `SearchResultSchema` returns `issues`, `projects` and `total`.